**Is the version header required?**

During a code review at a game studio, Mei notices that a teammate's script for removing former staff from the studio's Anthropic organization sends no version header. She wonders whether to mark that as a missing required field.

For the Claude API's Remove User endpoint (`DELETE /v1/organizations/users/{user_id}`, a beta organization endpoint that removes a member from the organization), the `anthropic-version` header is an optional string. The teammate's request is not lacking a required header by leaving it out. If Mei wants the script to match Anthropic's reference example, which does send the header, the value used there is `2026-10-21`:

```bash
curl https://api.anthropic.com/v1/organizations/users/$USER_ID \
    -X DELETE \
    -H 'anthropic-version: 2026-10-21' \
    -H "Authorization: Bearer $ANTHROPIC_API_KEY"
```